A streamed Claude Messages API reply can be missing from a trace even when spans have Full content, which is the basic requirement for recording replies. If the stream failed or the application stopped it before the Claude API had finished the response, the API's span doesn't include the reply. If the application didn't read the stream as the "Tracing a stream" guidance lays out, the Anthropic SDK's span doesn't include it. The attribute affected in both cases is `gen_ai.output.messages` on the `anthropic.messages.create` OpenTelemetry span.